Stable and beta labels both show up around Claude's browser use tool, and they refer to different things. The tool itself, declared as `browser_toolset_20260801`, is stable. A developer can process its calls by hand, though beginning from a partner's integration or from the SDK toolsets is the suggested route. The beta label belongs to the SDK piece: the browser toolset class in Anthropic's Python and TypeScript SDKs.